# Troubleshooting: I can't find or change the Claude Tag retention period

Claude Tag is Claude working in Slack. Its **Retention period for Claude Tag sessions** setting, which requires the Enterprise plan, deletes inactive sessions. These entries cover problems reaching it.

**I don't know where the setting is.**
The editable row sits in the **Data retention** section of **Organization settings > Data and privacy**. Owners and Claude Tag admins also get a **Retention policy** row in **Organization settings > Claude Tag** that displays the saved period, and its **Edit** button links over to the row in **Data and privacy**.

**I'm a Claude Tag admin and Edit doesn't work.**
Being a Claude Tag admin isn't enough for the button. Your role must also include **Privacy**. With **Can view**, the button opens the saved period; with **Can manage**, you can change it.

**I see the number but can't alter it.**
Your custom role probably sets **Privacy** to **Can view**. Only an Owner, or a member whose custom role has **Privacy** at **Can manage**, can set the period.

**I typed a new value and want to be sure it's saved.**
Every change takes two clicks afterward: **Apply changes**, then **Confirm changes**. That holds for starting (choose **Days** in the unit menu and enter the days), changing (enter a different number), and stopping (choose **Off**).

**I'm an Owner and neither row appears.**
If Claude Tag setup is finished and you see neither the **Retention period for Claude Tag sessions** row nor the **Retention policy** row, your organization doesn't have access to the setting.